An owner of an existing WordPress site may want to polish its pages, change its menus, connect a domain, look at its traffic or refresh its design. All five jobs appear in one Claude marketplace listing as things to do on "a site you already have". The listing belongs to the WordPress plugin, which offers this maintenance work alongside the creation of new sites.